**How fast a script may call the warehouse**

A developer writes a catalog crawler that lists tables across many Amazon Redshift schemas while also polling running queries. He wants to set sensible pacing and wonders whether he can request higher limits.

He cannot: the Amazon Redshift Data API's rate limits are non-adjustable, according to the redshift-api skill reference in Anthropic's claude-tag-plugins repository. The limits, in TPS (transactions per second), are:

- `DescribeStatement`: 100
- `ExecuteStatement`: 30
- `GetStatementResult`: 20
- `BatchExecuteStatement`: 20
- all other actions: 3

His status polling with `DescribeStatement` has the most room at 100 TPS. The crawler's `ListSchemas`, `ListTables` and `DescribeTable` calls fall under "all other actions", so they get only 3 TPS, and so do `ListStatements` and `CancelStatement`. The catalog walk is therefore the part of his script that needs the slowest pacing.